**Provisioning checklist: `ant` on a Linux server that has no browser**

This checklist prepares a remote Linux host, reached only through a terminal, to call the Claude API with the `ant` CLI.

1. **Install.** The install script serves macOS, Linux and Windows Subsystem for Linux (WSL) alike:

   ```bash
   curl -fsSL https://platform.claude.com/install/ant.sh | sh
   ```

   Repeat that command whenever the installation should be updated.

2. **Or install a particular version.** If this server has to match other machines, look up the version at github.com/anthropics/anthropic-cli/releases and hand it to the script after `sh -s`:

   ```bash
   curl -fsSL https://platform.claude.com/install/ant.sh | sh -s 2.24.0
   ```

3. **Choose an authentication method.** `ant auth login` is a browser-based flow, and this host has no browser. The CLI's other options include an API key, Workload Identity Federation, and Google Cloud credentials for Claude Models on Google Cloud (Anthropic managed).

4. **Add completion for the operators' shell.** For bash:

   ```bash
   ant @completion bash > /etc/bash_completion.d/ant
   ```

   For zsh, follow this with a shell restart or `autoload -U compinit && compinit`:

   ```bash
   ant @completion zsh > "${fpath[1]}/_ant"
   ```

5. **Send a test request.** Once the CLI is both installed and authenticated, `ant messages create` calls the Messages API with `--model`, `--max-tokens` and `--message`:

   ```bash
   ant messages create \
     --model claude-opus-5-6 \
     --max-tokens 1024 \
     --message '{role: user, content: "Hello, Claude"}'
   ```